**`form_input` (Claude API beta browser toolset)**

`form_input` sets the value of a form element on a web page. It is an action in the Claude API's beta browser toolset, with the input type `BetaBrowserFormInputInput`, and it covers four kinds of element: input, textarea, select and checkbox. Checkboxes take a boolean, while selects take an option value or the option's text.

```json
{
  "type": "tool_use",
  "id": "example_id_5",
  "input": {
    "target": { "type": "ref", "ref": "ref_7" },
    "value": true
  },
  "name": "form_input",
  "toolset_name": "browser"
}
```